**An assistant turn can cover several requests**

An assistant turn in a Claude API tool loop is all the work done on one user question, and it may take more than one request. Two tool lookups followed by an answer make three requests in one turn. Per-turn measurement sums `output_tokens` and `thinking_tokens` over all of them. In Python, set `output = thinking = 0` before the loop and add these lines after each response arrives:

```python
output += response.usage.output_tokens
if details := response.usage.output_tokens_details:
    thinking += details.thinking_tokens
```